**How do I wipe a Claude Tag Bundle's instructions entirely?**

*New to this API. I want the Bundle to keep its tools but carry no instructions.*

Send an update with `instructions` set to an empty string. That clears the text. In the Python SDK, for the Claude Tag API (beta, Claude Enterprise organizations only):

```python
client = anthropic.Anthropic()

bundle = client.beta.organization.claude_tag.bundles.update(
    "capp_011CZkZjLP1cWxj5EtMmdgbq",
    instructions="",
)
```

The first argument is the Bundle's ID, which starts with `capp_`. A Bundle is a named set of access, such as connectors, repositories and plugins, and its instructions are optional. Every Slack channel or workspace where the Bundle is attached shares the same instruction text, so clearing it isn't limited to one place. Your Enterprise Admin API key needs `write:claude_tag`.